On a computer that already receives Claude Code policy through mobile device management (MDM), that policy is where an admin puts SSH settings for Claude Desktop users with a Claude account. Windows machines hold it in the registry key `HKLM\SOFTWARE\Policies\ClaudeCode`, and Macs hold it in the managed preferences domain `com.anthropic.claudecode`. Three managed settings keys go there on every user's computer: `sshConfigs` for saved connections, `sshHostAllowlist` for approved hosts, and `disableDesktopLocalSessions` for turning off local sessions.